**Files vanished from our EFS bucket but CloudTrail shows no delete. Is logging broken?**

Possibly not. CloudTrail data events, which you turn on for the Enterprise Frontier Safeguards (EFS) bucket yourself, record each delete that a role makes, naming the role and its source identity (the label for that session's job). Lifecycle expiry is not in those events.

If you create a role to investigate, keep `anthropic-efs-` out of its name and path; the same goes for the role that runs Terraform. The bucket policy refuses roles whose names start with that prefix, except pathless roles in your account named `anthropic-efs-`, the bucket's 20-character digest and a hyphen.